**I figured Claude IDs on Google Cloud were identical to the Claude API's, but a colleague's config has `claude-haiku-4-5@20251001`. Typo?**

It's correct if your colleague uses Claude Models on Google Cloud (Google managed). On that offering, models from before the Claude 4.6 generation set off the snapshot date with `@` where the Claude API uses a hyphen:

```text
claude-{name}-{major}-{minor}@{YYYYMMDD}
```

Claude Haiku 4.5 is therefore `claude-haiku-4-5@20251001` there and `claude-haiku-4-5-20251001` on the Claude API.

Your assumption does hold for newer models. For the 4.6 generation and later, the Google managed offering matches the Claude API's dateless format, as in `claude-sonnet-4-6`. The separate Anthropic managed offering on Google Cloud matches the Claude API format for dated models too.